**I'm running a latency review of our Claude integration next week. What belongs on the checklist?**

Put four items on it: the model, the effort level, the shape of the prompts, and streaming.

1. **Model.** Claude Haiku 5.5 is rated Fastest in the current lineup, Claude Sonnet 5.6 is Fast, and Claude Opus 5.6 and Claude Fable 5.2 are Moderate.
2. **Effort.** The `effort` parameter steers thinking depth. It defaults to `medium` for Claude Haiku 5.5 on the Claude API.
3. **Prompts.** Actual latency depends on prompt length and output length as well as thinking effort.
4. **Streaming.** Streaming the output is another way to get faster responses.

The ratings are comparative, not measured times. Anthropic's "Reduce latency" guide covers all four items.